**We're eligible for Enterprise Frontier Safeguards on Amazon Bedrock. I figured zero data retention with Claude Opus 5.6 means connecting an S3 bucket first. True?**

No bucket is needed. If you're eligible for Enterprise Frontier Safeguards on Amazon Bedrock, your own use of Claude Opus 5.6 can qualify for zero data retention, and that doesn't require an Amazon S3 bucket.

Eligibility means you can qualify, so verify your status. Before you rely on it, confirm with AWS that zero data retention is on for your account. If you already have a bucket connected, ask AWS whether that bucket receives Claude Opus 5.6 data.

The Cyber Verification Program, one of Anthropic's verification programs, has its own requirements, so review those separately if you take part in it.